**Decision guide: which MCP client registration approach fits, according to SEP-991**

The Model Context Protocol (MCP) proposal SEP-991, created 2025-07-07, compared three ways for an OAuth client to become known to an authorization server. Two were already supported at that date. Pre-registration means that client developers or users manually register the client with every server. Dynamic Client Registration (DCR) means that the client sends its metadata to the authorization server's register endpoint at the moment it is needed. The third, which SEP-991 proposed, is the Client ID Metadata Document: a JSON file at an HTTPS URL, with the URL serving as the client identifier.

*Do the client developer and the server operator already have a relationship?* If so, SEP-991 calls pre-registration the optimal solution.

*Has a user discovered a server on their own, with the client developer and the server operator unaware of each other?* This is the "no pre-existing relationship" case, where both parties must establish trust without coordinating first. Client ID Metadata Documents were designed for it.

*Is DCR enough for that case?* It does register clients just in time, but it leaves the server with three burdens: a database of registrations with no upper bound, expiration handling, and the need to trust metadata that the client asserts about itself.

The authors considered Client ID Metadata Documents the better default for strangers meeting for the first time, and the proposed specification change reflected that ranking. Client ID Metadata Documents were to be added as a SHOULD, and DCR was to be changed to a MAY.

SEP-991 has Final status and is a historical record, so the current MCP specification and its changelog decide what is required today.